The Harvey MCP server, which connects Harvey to Claude, supports three kinds of work according to its Claude marketplace listing. It handles general legal inquiries, it performs analysis over Vault projects, and it answers research questions. The third capability has a stated limit: research questions are supported for select knowledge sources.